"How do Notion databases work?" is general knowledge, so `claude-haiku-5-5` answers it directly even with a Notion server attached. "What's in my Projects database?" is different: it matches what a tool on that server says it can do, and the tool gets called. Matching a request to a tool's described capability is how supported models decide when to call Model Context Protocol tools through the MCP connector, a beta Messages API feature.